**Q: So I spun up an authorization server on my laptop over plain http, pointed my C# MCP server at it, and now requests come back as 500. What did I break?**

The `http` address is the cause. ASP.NET Core's JWT bearer authentication, which a C# MCP server on .NET 10 uses to validate access tokens, downloads authorization server metadata over HTTPS only. Give it any other kind of URL and requests fail with a `500`.

For a local authorization server on plain HTTP, you can switch the requirement off inside `AddJwtBearer`:

```csharp
.AddJwtBearer(options =>
{
    options.RequireHttpsMetadata = false;
    // other settings
})
```

Do this only in development. Anywhere else, leave that line out and use an HTTPS metadata URL.